# How To Read the Staleness and Secrets Checks in `modernize-status`

The Code Modernization plugin's `modernize-status` command runs four steps: an inventory table of `analysis/$system/` and `modernized/$system*/` (a row per stage, with each artifact's presence and modification time), a staleness check, a secrets hygiene check, and a closing verdict. It repairs nothing itself. Its only write is a refresh of `analysis/$system/REPORT.html` through `python3 "${CLAUDE_PLUGIN_ROOT}/scripts/build_report.py" $system`, and if that fails or `python3` is missing, Claude notes it in one line and goes on.

**Handling stale artifacts.** An artifact is stale when it is older than something it derives from.

1. If the brief predates `ASSESSMENT.md`, `topology.json` or `BUSINESS_RULES.md`, it no longer reflects discovery. Rerun `brief`.
2. If an uplift's brief predates `DELTA_CATALOG.md`, or no catalog exists, the phase order was decided without the version deltas. Rerun `brief`.
3. If `TOPOLOGY.html` predates `topology.json`, rerun the render step of `map`.
4. If a `TRANSFORMATION_NOTES.md` predates `BUSINESS_RULES.md`, that module may not implement the latest rules, and the report lists which modules are affected.

**Handling secrets.** The command checks that `analysis/.gitignore` exists and covers `SECRETS.local.md` and `*.local.patch`, using `git check-ignore` in a git repository. When `SECRETS.local.md` exists, two further tests apply:

```
git ls-files --error-unmatch
git log --all --oneline -- <path>
```

The first should fail, which shows the file is untracked. The second should print nothing, which shows it was never committed. If either test goes the wrong way, Claude is told to say so prominently and to recommend rotation and history scrubbing.